**Briefing: IBISWorld in the Claude Marketplace**

**What it is.** The Claude marketplace on claude.com includes an IBISWorld plugin that users can add to Claude. Its headline offer is financials, risk data and analysis on 50,000 industries.

**What the listing claims.** According to the marketplace description, Claude becomes a personal industry analyst with the plugin. The description credits IBISWorld's coverage for this and states that coverage as thousands of industries and 10 million data points.

**Who it addresses.** Banking, consulting, accounting and sales are the four fields that the listing mentions by name, and it extends the list to other strategic workflows. Across these, the listing says, users can size markets, forecast trends and assess risk, all without leaving Claude.

**Which tools it provides.** Eight tools come with the plugin. In the order that the marketplace page gives them, they are `fetch_metadata`, `fetch_chapters`, `search_company`, `search_industry`, `search_industry_region`, `search_procurement`, `search_business_environment` and `search_segment_benchmark`. The two fetch tools open the list and the six search tools follow. Two of the search tools have "industry" in their names, `search_industry` and `search_industry_region`.

**Figures to keep apart.** The number 50,000 counts industries, 10 million counts data points, and eight counts the tools that the IBISWorld plugin provides.